`caller` is the field to inspect when you need to confirm that a tool call was programmatic, that is, made by Claude's code in the code execution container on the Claude API. Two further habits support that check. Log all tool calls and their results so that you can track the flow, and test each tool independently before you enable programmatic tool calling for it.